An outdoor cinema's scheduling bot on Claude Mythos 5.1 toggles its weather lookup off for indoor screenings and back on for lawn nights. Its developer wonders whether switching off and switching on need different ways of naming the tool.

They use the same one. In mid-conversation tool changes (beta), the block's `tool` field holds a reference, `{"type": "tool_reference", "name": "get_weather"}`, and that shape serves both block types inside a system message appended to `messages[]`:

```python
ref = {"type": "tool_reference", "name": "get_weather"}
off = {"role": "system", "content": [{"type": "tool_removal", "tool": ref}]}
on = {"role": "system", "content": [{"type": "tool_addition", "tool": ref}]}
```

Two rules apply. A tool added by reference must already be declared in `tools[]`, and a `tool_removal` message must come right before an assistant message or end `messages`. Send the header `inline-tools-2026-09-15` or `mid-conversation-tool-changes-2026-07-01`; Bedrock Mantle and Vertex have only the latter. Claude Sonnet 5 is not supported.